Reading transcripts from her Claude-based sports-statistics bot, a developer sees it query the same player's record more than once per question. She adds a prompt line telling it to reuse what it already fetched. What result would prove that the line worked?

The invoice alone cannot prove it. In an eval-driven cost-reduction search, each candidate must pass a mechanism gate: the effect predicted for the change has to be visible in the measurements. For an edit predicted to remove duplicate lookups, the evidence is fewer tool calls. She should record that prediction before the run, then compare tool-call counts against the current configuration. A lower bill with unchanged counts is a rejection. The edit must also pass the other two pre-registered gates: a held-out score within the named quality band, and cost strictly lower beyond the registered margin.